**Decision guide: which resumption token do you have? (beta Claude Messages API)**

Responses from `POST /v1/messages` can place an opaque token in `stop_details.resumption`. There are two kinds, with different rules, and `resumption.type` tells them apart. Both are sent back as `resumption: {"type": "enabled", "token": "..."}`.

**The type is `available`.** This kind continues a stopped turn. Resend the request with the response's content at the end of `messages` in an `assistant` message, together with the token. You have 24 hours, and the token must come back unchanged. Plan storage for a value that can be far larger than the rest of the response and whose size and encoding can change.

**The type is `available_on_other_model`.** This kind appears on a refusal and lets another model take over. The window is much shorter, with expiry 5 minutes after the refusal. Set `model` to a permitted fallback target of the refusing model and omit `fallbacks`. Then pick one of two forms:

- To continue the turn, finish `messages` with all of the turn's complete blocks.
- To begin the turn again, include none of them.

**The type is `unavailable`.** The stop has no token.

**The stop was a pause.** When `stop_details.type` is `pause_turn`, the server paused the turn, and you continue it by resending with the response's content in a final `assistant` message. That request also has to settle the token question, either by sending the token or by disabling `resumption`.

| `resumption.type` | Lifetime | Purpose |
|---|---|---|
| `available` | 24 hours | Continue the turn |
| `available_on_other_model` | 5 minutes | Another model takes over |